A first-year law student has forty pages of Torts notes and can discuss every case, yet she freezes when asked to state a rule from memory. The flashcards skill in the law-student plugin, part of Anthropic's GitHub repository anthropics/claude-for-legal, is built for that gap. She invokes it as:

```
/law-student:flashcards
```

The skill either generates flashcards or drills them, with black-letter memorization as the goal. It sorts cards into Leitner-style buckets, which are stages a card moves through (new, learning, review, mastered) according to how she answers. Each subject's deck is stored as its own markdown file. In drill mode she answers a question, sees the rule, and assesses her own performance, and that self-assessment determines where the card goes next.